**Tracing an answer that came from an unexpected model**

A developer requests Claude Sonnet 5.5 (`claude-sonnet-5-5`) with the `fallbacks` field set and finds that another model wrote the reply. Two questions follow: what was the sequence of models, and what kind of refusal caused each switch? With server-side fallback (beta `server-side-fallback-2026-07-01`), the Claude API response answers both. The refusal categories are in the response's `fallback` blocks. The ordered list of models that ran is in `usage.iterations`.